`--agent-proxy-url <url>` points a Claude Code self-hosted runner at a self-hosted Agent Proxy. The value is an `https://` URL, and it must not include a user name or password. The matching environment variable is `SELF_HOSTED_RUNNER_AGENT_PROXY_URL`, and the setting is unset by default. Two other flags are incompatible with it: `--proxy-authorization-command` and `--proxy-authorization-file`. The runner executes cloud sessions on your own hosts as part of self-hosted environments, currently in public beta on Team and Enterprise plans.